A monitor that looks only at idle sessions can overlook tool calls that need an answer in Claude Managed Agents (beta). Two situations let a call wait on you without the session leaving the `running` state: open workflow runs, and sessions that have async tools. Respond to every call as soon as its event comes in. For async tools specifically, widen your periodic session listing so it also searches `running` sessions for calls awaiting a reply.